**`Not executed: an earlier action in this turn failed.`**

`Not executed: an earlier action in this turn failed.` is the exact text for browser calls that your application skips under the halt rule of the Claude API's browser use tool (`browser_toolset_20260801`). The rule applies to a batch, a turn with several calls. Execution ends at the first failure. That call's result has `is_error: true` and your own description of the problem. Every call after it in the turn stays unexecuted, yet still gets a result with `is_error: true` and this sentence.